**Q: Examples of custom impact metrics for research?**

Four appear in the Optimization Function Selection reference, which belongs to the scientific-problem-selection skill in Anthropic's bio-research plugin. They are meant for cases where the standard evaluation frameworks (basic science, technology development, invention) don't fit a project:

- **Frugal science** is measured by how many children in low/middle-income countries gain access to microscopy.
- **Neglected disease** work is measured in quality-adjusted life years saved per $100 invested.
- **Sustainability** is measured as tons of CO₂ equivalent prevented × cost-effectiveness.
- **Equity** is measured as the reduction in a disparity metric × the number of people affected.